Guessing at the syntax, the builder of a wilderness first-aid quiz bot writes the word "auto" to let the API choose a substitute model after a refusal:

```json
{ "fallbacks": "auto" }
```

The Claude API responds with a 400 `invalid_request_error` reading `fallbacks: Input should be a valid array`.

Server-side fallback is a beta on the Claude API and on Claude Models on Google Cloud (Anthropic managed). Its `fallbacks` field takes either a list of entries or one specific string, `"default"`. Every other string, including a bare model name, triggers this error. The corrected value is:

```json
{ "fallbacks": "default" }
```

The header has to be `server-side-fallback-2026-07-01` as well, because `"default"` sent with `server-side-fallback-2026-06-01` produces the identical message.